**Q: My MCP client forwards sampling requests to the Anthropic API. Are the stop reason strings identical on both sides?**

No, the naming differs. SEP-1577 (Sampling With Tools, created 2025-09-30) listed the Anthropic API's `stop_reason` values as `"end_turn" | "max_tokens" | "stop_sequence" | "tool_use" | "pause_turn" | "refusal"`. The Model Context Protocol field it defined on `CreateMessageResult`, the response to `sampling/createMessage`, uses camelCase names:

```typescript
stopReason?: "endTurn" | "stopSequence" | "toolUse" | "maxToken" | string
```

Note that the SEP writes `"maxToken"` in the singular, against Anthropic's `"max_tokens"`. It names four values where the Anthropic list has six, and keeps the open `string` for compatibility. The proposal is Final and preserved as history, so verify the spellings in the current MCP specification.